Ten days into the month, a karaoke-bar franchise launches a song-suggestion bot built on Claude in Microsoft Foundry. The bookkeeper asks the developer two things: when the first charge will arrive, and roughly how large it will be. The developer is about to estimate the total by hand in a spreadsheet.

Usage of Claude in Microsoft Foundry is counted in Claude Consumption Units (CCUs) and billed through the Azure Marketplace. It is metered every hour and invoiced once a month in arrears on the Azure bill, so the charge comes after the usage that it covers. CCUs are not prepaid credits, and nothing has to be bought up front.

For the second question, Azure's Cost Management fits better than the spreadsheet. It monitors the costs associated with Claude usage and forecasts them, which gives the bookkeeper an estimate before the invoice arrives.